**Our bug tracker has a pile of small issues nobody gets to. I assumed Claude Code could only chew through them one at a time while I watch. True?**

No. Claude Code cloud sessions, which run on cloud infrastructure with code from your GitHub repositories, are a good match for clearing a bug backlog in the background. Hand Claude several issues from the list and let them all run in parallel. Every task moves ahead independently in its own isolated environment, so several fixes progress at once and you don't have to keep an eye on each one. More than one task can target the same repository at the same time, which means the bugs can all come from a single codebase.